Someone with a stream of asks and fixes can send them to Claude as they come up without opening a new chat for each. Inside a redesigned Claude project (beta on Team and Enterprise plans), Claude gives every ask its own thread and works on those threads in parallel. Decisions already made persist because new work draws on the project's existing knowledge, and a single place shows completed work alongside the items waiting on the user.